**Order of operations for HIPAA readiness on Claude Models on Google Cloud (Anthropic managed)**

Several steps in enabling HIPAA readiness only work in sequence, and the last can't be undone. The offering is the Claude API run by Anthropic and reached through a Google Cloud project.

1. **Pick the organization.** It must have no zero data retention (ZDR) arrangement. ZDR is available on request on this offering, so check whether yours has it. If so, set up a separate organization in another Google Cloud project.
2. **Confirm pricing.** The organization needs active negotiated pricing with Anthropic. A separate organization created in step 1 needs its own.
3. **Wait for the card.** The **HIPAA compliance** card can take a day or more to show up in the Claude Console after pricing takes effect.
4. **Read before committing.** Check the feature eligibility table and what HIPAA readiness does not cover. The HIPAA Implementation Guide at `trust.anthropic.com/resources` lists requirements and covered features.
5. **Open the Claude Console with `roles/claude.admin`.** If a requirement is unmet or the card is still missing, contact your Anthropic account representative or the Anthropic sales team.
6. **Add a second recipient, if wanted.** Anthropic emails the record of your Business Associate Agreement (BAA) acceptance to the account setup address. One more address in the same domain can be entered, but only before accepting, and not if the setup address uses a public email provider.
7. **Accept the BAA.** If any workspace has a customer-managed encryption key, the email might not be sent, so download the BAA from the card.

**Warning:** HIPAA readiness is permanent and covers the whole organization. No administrator can disable it, and it doesn't carry over from another Anthropic organization.